**`"adaptive"` versus `"enabled"` on models that take both**

Both `"adaptive"` and `"enabled"` are valid `thinking` types in the Messages API for three models: Claude Mythos Preview, Claude Opus 4.6 and Claude Sonnet 4.6. The first value lets Claude determine whether and how much to think. The second selects extended thinking, a deprecated mode that requires `budget_tokens` and makes Claude think against that token budget. Wherever a model accepts the two, the recommended type is `"adaptive"`:

```json
"thinking": {"type": "adaptive"}
```